# Design note: two layouts of "Expanding your skills" in the Claude monthly recap

Claude's monthly recap (Free, Pro, Max, and Ultra plans, with memory on; not Team or Enterprise) is meant to show usage patterns without judging them. Besides the topics a person spent time on and when they tend to use Claude, it points to where they might try something new, and the person chooses whether to change anything. The "Expanding your skills" section can appear in two forms.

**Current layout.** There are two lists. "Where you're working well with Claude" holds short notes on habits that are working, each with a check mark. "2 things to try," or "One thing to try," holds one or two cards. A card carries a suggestion drawn from the user's activity and a button for acting on it, such as "Copy a prompt" or "Connect this tool." Either list can be absent.

**Older layout.** Cards are arranged under four AI fluency skills:

- Delegation concerns what to hand off and what to keep.
- Description concerns the context given to Claude.
- Discernment concerns weighing what comes back.
- Diligence concerns how AI use is represented in one's work.

Each card pairs an observation with a concrete next step, like creating a skill or a project. The web and Claude Desktop show up to four cards, while iOS and Android show up to three.

**Why the older form can still appear.** Recaps are saved, which is also why a user normally sees the same recap for a period on every device. A recap saved in the older layout keeps its cards until it is regenerated. The refresh icon beside the range dropdown does that, for the range currently selected.